Every recent event fails while older ones pass: that is the pattern an on-call developer at a music licensing marketplace sees in the check of Anthropic's access records. None of the failing events even has a `user_profile_id`.

An outdated `axt-verify`, the verifier for the Access Transparency transparency log (beta), produces this. Once the log writes a leaf version (entry format) that the installed release does not rebuild, the release reports every event with that version as a verification failure, with exit status `1`. This happens even when the event has none of the version's optional fields. Leaves of versions the release rebuilds verify as before.

Run `axt-verify version`; version `0x02` needs `v0.2.0` or later. Run a release that rebuilds the version on the same `--state` file. These failures then clear, and the append-only check continues from where the last run ended.